**How do I test a claim like "this change doesn't cost you the Claude prompt cache"? The evidence I was shown came from a first-party app, not the API.**

Run an API-side probe: make the change through the Claude API yourself and inspect the usage fields, including `cache_read_input_tokens`. Reports about keeping the cache that come from first-party product surfaces don't transfer to API customers, because the serving path differs.

A past raw-API probe shows the pattern to copy. On a current top-tier Claude model it compared top-level effort switches with same-effort continuations, and found the full prefix re-billed on 3 of 3 switches and on none of 9 continuations. Comparing requests with the change against requests without it tells you whether the claim holds for your traffic.